`SpendLimit` is the object in the Claude platform's organization API that represents a configured spend limit. One `SpendLimit` caps metered spend for a single scope (what the limit applies to) over a single period (the window over which the limit resets). Its `type` field always holds the string `spend_limit`, which is also the field's default. Its `id` is a unique tagged identifier of the form `spl_...`.

```json
{ "type": "spend_limit", "id": "spl_..." }
```

The fragment above shows only these two identifying fields.